`bash`, `read`, `write`, `edit`, `glob` and `grep` make up the whole toolset of the worker that the `ant` CLI provides for self-hosted Claude Managed Agents environments. The set of six is fixed, and custom tools call for the SDK's `EnvironmentWorker` instead. Launching the CLI worker takes the environment key, a value beginning with `sk-ant-oat01-` that is generated in the Console on the environment page, plus the environment ID:

```sh
export ANTHROPIC_ENVIRONMENT_KEY=sk-ant-oat01-...
ant beta:worker poll --environment-id env_... --workdir /workspace
```